**Compaction in Claude Code**

Compaction is what Claude Code does to a conversation once the context window limit is reached. The context window is the space that holds the conversation, file contents, command outputs and other material Claude can reference. When Claude Code compacts, it automatically determines what it can remove or summarize, which brings the context window back down to a usable size.